"Is the shell tool switched on for this agent, and what about editing?" A technical lead at an architecture firm puts the question to Sofia, who maintains the firm's infrastructure code. She answers it from the `anthropic_beta_agents` data source of the Anthropic Terraform provider, which is in public beta.

The per-tool settings are in the list `items.tools.agent_toolset_20260401.configs`. The `bash` and `edit` configs there have an identical shape, with two read-only attributes each. `enabled` is a Boolean. `permission_policy` has the type Attributes and holds the permission policy for tool execution.

```text
items.tools.agent_toolset_20260401.configs.bash.enabled
items.tools.agent_toolset_20260401.configs.bash.permission_policy
items.tools.agent_toolset_20260401.configs.edit.enabled
items.tools.agent_toolset_20260401.configs.edit.permission_policy
```

Sofia reports both values for each of the two tools, since `enabled` and `permission_policy` are separate attributes. Because they are read-only, the data source lets her view them and not change them.